To bring work saved in the closed Claude Science desktop app into Claude, a person adds it at claude.ai/move-claude-science. Waiting won't accomplish the transfer, since the work stays undeleted but isn't moved automatically. Admins who managed the standalone app for a Team or Enterprise organization can give that link to members who ask where to add their saved work.